**Q: Each of our packages has its own owning team. Where should each team's Claude Code conventions go?**

Give each package its own `CLAUDE.md`, placed inside the package directory next to the code, such as `packages/api/CLAUDE.md`. This per-directory approach is the right fit in Claude Code when directory owners maintain their own conventions and you want the instructions versioned together with the code they describe.

Loading depends on where the session begins. If someone launches `claude` from `packages/api/`, that package's `CLAUDE.md` is loaded at launch. If they start somewhere else, such as the repository root, the file loads on demand during the session instead. The alternative, a path-scoped rule in the central `.claude/rules/` folder, suits teams that prefer every convention in one place.